**Integrated apps** is the alternative deployment page for the Claude for Microsoft 365 Office add-in in Claude for Government, where the add-in is in early access. It applies when the Microsoft 365 admin center shows **Integrated apps** instead of **Add-ins**. The administrator selects **Settings > Integrated apps**, selects **Upload custom apps**, and chooses **Office Add-in** as the app type. Microsoft doesn't offer this page in its government clouds, so GCC, GCC High, and DoD tenants use **Settings > Add-ins**.